**When the design in your head moves and responds**

A teacher imagines a solar system page where planets orbit and clicking one reveals its details, yet the prompt says only "make a page about the solar system." With a current Claude model, such as Claude 4.6 or later, the orbiting and the clicking should be written into the prompt. Asking for each animation and interactive element you want is the practice of requesting specific features explicitly, one of the adjustments to make when migrating from earlier Claude generations.